When a result comes back with `is_error=True`, an application often has to sort the failure by cause, such as a 429 versus a 500 or a 529. Version 0.1.76 of the Claude Agent SDK for Python exposed the HTTP status code from failing API calls for this purpose, in a form that is safe to log. The code appears on `ResultMessage` as `api_error_status`, which holds either an integer or `None`.

```python
def failed_with_429(result: ResultMessage) -> bool:
    return result.is_error and result.api_error_status == 429
```